A platform that expects a closed-down workspace to erase its contents would be mistaken. On Claude Platform, files and message batch results in a workspace linked to an Enterprise Frontier Safeguards (EFS) customer's user profile continue to exist after the step, but the platform can neither download nor delete them any longer. Requests stop as well, although possibly with a delay, and nothing reverses the change. All downloading and required erasing therefore has to be finished before this step, which is archiving the linked workspace.